**Decision guide: is Claude Code 2.1.282 enough, or do you need 2.1.283?**

Two consecutive Claude Code releases came out on September 24, 2026 (2.1.282) and September 25, 2026 (2.1.283). Run `claude --version`, then match your need to the release that delivered it.

**Delivered in 2.1.282**

- *Long lines of text on a wide monitor.* The `maxProseWidth` setting was added to cap the width of Claude's prose in wide terminals. It leaves tables and code blocks at full width.
- *A gateway that should stay ready during a database failover.* The Claude apps gateway gained `store.readiness_grace_seconds`, letting its `/readyz` endpoint remain ready during a short Postgres outage.
- *Refusal and Managed Agents guidance in the `claude-api` skill.* The updated skill stated that refusals occurring mid-stream are billed at normal rates and that refusals occurring before output count against rate limits. It recommended `ant apply` for storing Managed Agents resources as files under version control.

**Delivered in 2.1.283**

- *Recovering from an unreadable plugin record.* When `installed_plugins.json` could not be read at all, Claude Code kept what it contained in a file beside it and then rebuilt it. Running `claude plugin list` told you the name of the kept file.
- *Reading a private repository in the cloud.* Adding a repository to a running cloud session was improved so that a private one, readable but not pushable by your GitHub account, attached for reading.

A developer who only wants narrower paragraphs needs 2.1.282. A developer worried about losing the contents of an unreadable `installed_plugins.json` needs the improvement from 2.1.283.